**Q: I keep seeing `anthropic.session.turn` in our traces and nothing in my code is called that. What is it?**

It comes from the Claude API, which emits this OpenTelemetry span for Managed Agents sessions. It represents a turn: the work that the agent does on a session thread for one trigger, such as a message. The turn starts when the thread enters the `running` state and ends when the thread leaves that state. The span's kind is `INTERNAL`, unlike the API's spans for requests, which are `SERVER`. Note the singular `session` in the name. Spans for session requests use the plural, as in `anthropic.sessions.create` and `anthropic.sessions.events.send`.